**The Claude app and the Claude GitHub App in Claude Tag**

The Claude app and the Claude GitHub App are the identities that Claude Tag shows in Slack and on code when it acts as itself, rather than through a member's personal connectors. In Slack, it posts as the Claude app, and its work happens in threads that anyone in the channel can read. On code, commits and pull requests show the Claude GitHub App as the author, and each one links back to the Slack thread it came from.